**Q: How does Accenture present itself in the Claude partner directory, and how big does it say it is?**

Accenture appears on the Claude marketplace's Service partners page, a directory of certified experts who help organizations roll out Claude, in the Global Premier tier. Its listing calls it "a global professional services leader helping enterprises reinvent with AI, cloud, and digital technologies." Accenture puts its size at 779,000 people and cites deep industry expertise. It says that it delivers innovation at scale and creates measurable value worldwide through four lines of work: strategy, consulting, technology and operations.